Yuki has taken over an established repository with its own ways of doing things. Claude Code keeps asking her about the project's conventions, and she has resorted to pasting the same explanatory paragraph from a notes file again and again.

The `/init` command in Claude Code replaces that workaround. She runs it in Claude Code for that repository:

```
/init
```

Running `/init` generates a file named `CLAUDE.md` from the repository, so the assistant stops re-asking about the project's conventions. Because the file is produced from the repository itself, Yuki does not have to write it from a blank page. The Claude Code champion kit names this as a reusable technique worth telling teammates about, since any colleague facing the same repeated questions can run the same command.